**stdout and stderr for plugin LSP servers**

stdout is reserved for protocol messages on an LSP (language) server that a Claude Code plugin declares: Claude Code reads everything on that stream as protocol traffic and nothing else. Log output has to go to stderr instead. Messages on stdout also have size limits. Claude Code accepts message headers up to 64 KiB and a message body up to 32 MiB.